When a Claude Enterprise report tracks skill usage per RBAC group, it should key on the identifier and treat the display name as a label. The name can be null, either because the group was deleted or because resolution failed, and it is supplied only when name resolution is available. In the beta Get Skill Usage response (`/v1/organizations/analytics/skills`), that label is `rbac_group_name`. The stable key is `rbac_group_id`, a tagged value of the form `rbac_group_...` that matches the spend-limits API spelling and is returned only with `group_by[]=rbac_group_id`.